**Q: A colleague told me about ten charts, collected in an exhibit block at the back, would satisfy Anthropic's initiating-coverage template. True?**

No, on both counts. The report template of the initiating-coverage skill, in Anthropic's anthropics/financial-services repository, calls for 20-30+ charts across the equity research report. It also says they should be embedded within the text and not grouped separately.

Three subjects get specific emphasis. Revenue by product or segment is shown as a stacked area chart, revenue by geography is shown as a stacked bar chart, and financial performance trends are covered by multiple charts.